**Q: My understanding is that when Claude Security in Claude Code reports a vulnerability, a different agent has checked it than the one that found it. Do I have that right?**

Yes, that matches how Anthropic describes the beta plugin. A scan with the Claude Security plugin for Claude Code has three parts. The plugin maps your repository, it sends out agents to search for vulnerabilities, and it hands each finding to separate agents for verification. Discovery and checking are therefore split between different agents, and the check applies to every finding. Anthropic's Jul 22, 2026 announcement showed an example of the result: `/claude-security` turning up a verified SQL injection in the Claude Code terminal.